**Auditing or rolling back a change to agent memory**

A developer who wants to review how a stored memory changed, or undo a bad edit, needs a record of each change. Claude Managed Agents (beta) keeps that record automatically per mutation: whenever a text document in a memory store (the persistent memory shared across sessions) is altered, an immutable snapshot is captured. Such snapshots are named memory versions. They are recognizable by IDs of the form `memver_...`, whereas the memories themselves use `mem_...` IDs.